An interior design chatbot's reviewer wants each message that Anthropic flagged listed with its user profile. The developer's helper throws a missing-key error on some inputs and gets nulls on others.

The two behaviors come from two delivery routes. In the Safety Cases API (beta, within the Compliance API), every entry in a Safety Case's `transcripts` array holds an `item_id` and a `user_profile_id`:

```json
{
  "item_id": "msg_01XFDUDYJgAACzvnptvVoYEL",
  "user_profile_id": null
}
```

The API gives `null` in two situations: there is no user profile ID, or the message is more than 28 days old. A `null` alone therefore doesn't show which applies. A Safety Case file, which Anthropic can write to a bucket in the customer's own cloud account, omits the key when there's none. The helper must treat both an absent key and `null` as "no value here".